**Building a GoCardless payment integration from Claude**

A developer who needs to integrate with the GoCardless payment API can get guidance on that work without leaving Claude. The Claude marketplace on claude.com carries a listing aimed at this job, which describes the help on offer as context-aware guidance for constructing such integrations. That listing is the plugin named GoCardless.